An internal runbook for a service built on Claude Models on Google Cloud (Anthropic managed) needs two escalation contacts, because no single channel covers every kind of problem. One entry should handle trouble with the Google Cloud account, with access, or with billing, and its contact is Google Cloud Support. The other should handle anything about Claude, such as a model question, an error from the API, or a rate limit, and its contact is Anthropic Support.